**I can't find an "Unpause" button in the console of our self-hosted Claude Managed Agents server. The pause came from risk detection. Where do I click?**

Look for **Resume**, which is the console's name for unpausing. Whether you can use it depends on your role: only an administrator can lift an automatic pause that risk detection set. If you aren't one, ask an administrator to do it.

Don't treat the resume as final. Risk detection's next check can pause the agent again. The usual checks before any unpause also apply, such as waiting until the agent's `status.type` is `paused` and stopping each sandbox that you suspect, since a running sandbox can regain Git and gateway access.